**Submitting a bug report from Claude Code**

A report cannot be sent from Claude Code until it has a description, a requirement that release 2.1.178 introduced on June 15, 2026. That release also ended a behavior in which the text of a model refusal could become the GitHub issue's title. The command affected by both changes is `/bug`.